Teams that write their own automation for a Claude Enterprise MCP tunnel can call the same beta interface that the tunnel stack's setup component uses to add its certificate authority (CA). A call made with a setup token has to carry one required header, exactly as written here:

```
anthropic-beta: mcp-tunnels-2026-06-22
```

The interface in question is Anthropic's tunnel certificate API, and the header name is `anthropic-beta`.